A new office manager at a veterinary group, Leilani, inherits twelve laptops that have no managed Claude Desktop settings at all. She wants to know what currently decides which local add-ons staff can install, and whether unsigned ones are refused.

The add-ons are desktop extensions, local MCP servers installed in Claude Desktop. Four device keys, settings that a device management tool installs on a computer, affect them: `isDesktopExtensionEnabled`, `isDesktopExtensionDirectoryEnabled`, `isDesktopExtensionSignatureRequired` and `developerModeEnabled`.

While none of the four is set on a computer that signs in to claude.ai, the organization settings decide what members can install there, and unsigned extensions are allowed. For Leilani's Team plan, that means looking at the allowlist in **Organization settings > Connectors**, which is off by default unless the organization's configuration turns it on. Refusing unsigned extensions requires an IT administrator to set `isDesktopExtensionSignatureRequired` to `true`.